**When a bootstrap server fits**

A bootstrap server is an organization-operated HTTPS endpoint that returns each user's configuration for Claude Desktop on third-party (3P), which is Claude Desktop in third-party inference mode. It suits an organization that doesn't use MDM. It also suits one where per-user credentials or frequently changing settings would make per-group profiles unwieldy, since the server keys its response to the signed-in user.